Needing more than Scale tier limits leads to one Claude Console page, but the action there depends on the platform. On Claude Platform on AWS and on Claude Models on Google Cloud (Anthropic managed), the option to look for is **Request higher limits**, to be used if it is shown. Otherwise, a Claude API organization contacts sales from that page, which is titled Rate limits. The level above Scale is the Custom tier.